**Q: Why do I see two different lists of routing rules in Claude for Government? Which one should I be editing?**

People reach a Claude for Government tenant in two ways, and each has its own list of routing rules, the instructions that place a person in an organization.

* **Sign-in rules** are evaluated every time someone signs in.
* **Provisioning rules** are evaluated when your directory creates or updates someone through SCIM, the protocol identity providers use to push users and groups. They match on synced directory groups.

Edit the list that corresponds to how the person arrives. A change to a provisioning rule applies after you save it; you don't need to wait for the next directory sync.